A developer building a Model Context Protocol (MCP) client may find documented patterns for handling agent skills and wonder whether the authoring group can mandate them. It cannot: documenting patterns is allowed, but requiring particular client behavior lies beyond its remit. This limit applies to the Skills Over MCP Working Group, whose charter excludes client implementation mandates from its scope.